**Sample Claude Desktop policy for Cowork (local mode) under the HIPAA configuration**

Anthropic's sample Claude Desktop policy for Cowork (local mode) under the HIPAA configuration, an organization setting on Claude Enterprise plans, sets four keys. A policy is a set of settings that a device management tool installs on each computer.

| Key | Value |
| :- | :- |
| `forceLoginOrgUUID` | The organization ID |
| `isLocalDevMcpEnabled` | `false` |
| `isDesktopExtensionEnabled` | `false` |
| `otlpContentCapture` | `[]` |

Anthropic recommends the sample as a starting point. Each organization remains responsible for deciding what its own environment needs and for confirming that its configuration meets those needs.